An accounting software team notices that its invoice-reconciliation agent was pointed at the wrong quarter and is still working. Someone suggests cutting off the service account that launched it.

That would not halt the work. With Claude Managed Agents on Claude Models on Google Cloud (Anthropic managed), the Anthropic-run Claude API accessed through Google Cloud, access is checked at session creation only. A running session is stopped this way:

1. Send the session a `user.interrupt` event, and do not follow it with a `user.message` event.
2. Wait for the session's status to read `idle`.
3. Archive or delete the session if there is no further use for it.

For this team, step 1 means holding back any message explaining the wrong quarter. Step 3 is optional and depends on whether they want to keep the session.